**Q: Zoom Video SDK on Windows. Win32, WinForms or WPF: which performs best, which is hardest?**

Win32 is rated best for performance and WPF is rated the most complex. These ratings come from the UI Integration Guide for Zoom Video SDK Windows, part of the partner-built Zoom plugin in the anthropics/knowledge-work-plugins repository:

| Aspect | Win32 | WinForms | WPF |
|---|---|---|---|
| Performance | Best | Good | Good (extra conversion) |
| Complexity | Medium | Medium | Higher |

Win32, the native C++ option, and WinForms, a C# option, share the Medium complexity rating, but Win32 leads on performance. WPF gets the same Good performance rating as WinForms, with the qualifier that it does an extra conversion, since WPF apps convert video to BitmapSource.